**How do I prove thinking caused our spend increase after an upgrade?**

*Finance noticed higher output charges the week we moved to Claude Sonnet 5. Prompts didn't change. I need a number to show them, and ideally a fix.*

The number is `usage.output_tokens_details.thinking_tokens` in each Claude API response. Claude 5 and later models think by default, and thinking is billed as output. If your code was written for a model where thinking is off by default, it pays for thinking on these models without any edit on your side.

In Python:

```python
print(response.usage.output_tokens_details.thinking_tokens)
```

The fix is to lower effort. Record that field for a set of typical requests, reduce effort, run them again, and compare the before and after values to measure the change.